"Do we reissue every secret on cutover day?" A seed-catalog retailer's backend starts sessions for a product-description agent, and the agent's commands are moving to the retailer's own hosts.

The backend's secret stays as it is. When Claude Managed Agents (beta) switches from a cloud environment to a self-hosted sandbox, the credentials that the application uses carry over, whether they are an API key, AWS credentials or Google Cloud credentials.

One credential is added, and it belongs to the worker, the program that executes the agent's bash and file tool calls on your machines. It is called an environment key. You generate it in the Claude Console, and storing and rotating it is your job.

On Claude Platform on AWS and Claude Models on Google Cloud (Anthropic managed), skip that step: the worker there has no environment key and authenticates with the platform's credentials.